**Q: We're building on Claude Fable 5 and I'd love a worked guide on what to do when it refuses something. Has Anthropic published one, and what's in it?**

Look in Anthropic's cookbook for the guide titled "Classifier fallback and billing for Claude Fable 5." It covers detecting a refused request and then falling back, which means sending the request on to another model. The guide treats two places where that fallback can happen on Claude Platform: on the server or in the SDK. That makes it relevant to a Claude Fable 5 application whichever of the two you choose. You can find it at https://platform.claude.com/cookbook/fable-5-fallback-billing-guide.